**How to tune a Zeeg AI phone agent from Claude**

Zeeg's plugin in the Claude marketplace contains a skill called agent-tuning, written for Zeeg's AI phone agents, which are also described as voice agents. The skill sets out a sequence of review, suggestion and approved change.

1. **Add the plugin.** The Zeeg listing offers an "Add to Claude" link. The plugin connects to the Zeeg MCP server, which is reached at api.zeeg.me and hosted in Germany.
2. **Ask for a review.** The agent-tuning skill instructs Claude to go through the phone agent's calls using the Zeeg MCP tools.
3. **Read the proposals.** Claude is told to suggest concrete improvements to the agent's prompt, greetings and routing.
4. **Approve what should change.** The skill has Claude apply the improvements that the user approves, so the decision on each suggestion belongs to the user.

For example, a user might receive one suggestion to reword the greeting and another to adjust routing. If the user accepts the greeting change alone, that is the one the skill tells Claude to apply.

One point about the calls under review comes from the Zeeg plugin listing. It states: "Every voice agent call opens by telling the person that an AI is calling and that the call is recorded and transcribed." By the listing's account, then, the people whom a voice agent calls hear at the start that they are dealing with an AI and that a recording and transcript are being made.